# Briefing: where the Tres Finance commit skill holds back

**Subject:** `tres-data-collection-commit`, a skill in the TRES Finance plugin for Claude Code. It triggers a commit, the Tres Finance job that collects on-chain data for onboarded wallets, and is the second step of onboarding, between wallet upload and balance validation. At four points the skill limits what Claude does.

**Missing prerequisites.** Two conditions end the workflow early. A failing `get_viewer` call leads Claude to report that the TRES MCP is not connected and stop. An org with no onboarded wallets gets `totalCount: 0` from the `internalAccount` query, and Claude then points to `tres-wallets-upload` and stops.

**Optional arguments.** During onboarding, Tres is left to choose its defaults. Claude adds `fromDate` and `toDate` to the `triggerCommit` mutation only when the user specifically requests a date range, and `commitId` only when the user asks to retry a specific commit. A requested range is given in ISO 8601 UTC and is confirmed in the summary the user sees before the mutation fires.

**Balance validation.** After reporting the result, Claude names the next onboarding step, which is validating the collected balances against DeBank, and words it as a suggestion. The skill's wording invites the user to say *"validate my balances"* once collection has finished. Claude is told not to auto-trigger the validation skill, because the commit runs asynchronously and its data may not be ready immediately. The user has to opt in.

**Cancellation.** Stopping a commit in progress is out of scope. Asked to do so, Claude notes the existence of `killCommits` and offers a handoff to another skill or the TRES UI.